A technical writer at an online school is documenting the class that receives meeting events in the school's Windows app. She wants the full set of callbacks that the Zoom Meeting SDK demands.

According to the Virtual Method Implementation Guide in the partner-built Zoom plugin (Anthropic's knowledge-work-plugins repository), the interface `IMeetingServiceEvent`, declared in `SDK/x64/h/meeting_service_interface.h`, requires 9 methods. The first eight are cross-platform. The ninth is Windows-only but must be implemented on Windows.

```cpp
class MeetingServiceEventListener : public IMeetingServiceEvent {
public:
    void onMeetingStatusChanged(MeetingStatus status, int iResult) override;
    void onMeetingStatisticsWarningNotification(StatisticsWarningType type) override;
    void onMeetingParameterNotification(const MeetingParameter* meeting_param) override;
    void onSuspendParticipantsActivities() override;
    void onAICompanionActiveChangeNotice(bool bActive) override;
    void onMeetingTopicChanged(const zchar_t* sTopic) override;
    void onMeetingFullToWatchLiveStream(const zchar_t* sLiveStreamUrl) override;
    void onUserNetworkStatusChanged(MeetingComponentType type, ConnectionQuality level, unsigned int userId, bool uplink) override;
#if defined(WIN32)
    void onAppSignalPanelUpdated(IMeetingAppSignalHandler* pHandler) override;
#endif
};
```

She notes that a missing method causes abstract class errors at compile time, and that other SDK versions can require a different set.